The `x-ads-audience-review` skill, found in the Claude marketplace plugin X Ads - Automations.app, gives Claude two cautions about targeting on X Ads (Twitter Ads). First, X keywords are to be used as signals and not as Google Search query match types. Second, follower look-alikes are to be treated as similar audiences and not as guaranteed followers.